Sonatype Guide, a Claude Code plugin for dependency security analysis, is used through prompts once it has been installed and its API token has been set. Its Claude marketplace listing suggests four examples to try: "What vulnerabilities exist in log4j 2.14.0?", "Scan my package.json for vulnerable dependencies", "What's the most secure version of lodash?" and "Evaluate the quality and licensing of this npm package".